Priya leads the team behind a hotel booking assistant. Her engineers have changed one specialist agent so that the main agent calls it like a function instead of handing over the conversation, and the eval has been rerun. She wants to know what conclusions the numbers can lead to and who chooses.

Anthropic's single-agent-loop-kit, a reference implementation on GitHub, answers this in step 4 of its skill, "Keep a subagent, called as a tool". The step's Decide stage sorts the comparison with the last kept variant into four outcomes: holds, unclear, worse, and still worse after a fix. Each has its own recommendation: keep, run more reps, fix, or revert to the handoff. Claude, following the skill, only recommends an action at the check-in. The person makes the call, so the choice is Priya's.